The Claude Code feedback dialog, used when you report through `/feedback`, asks how much conversation history to include before you submit. The default is the current session only. The alternative is the current session plus other sessions from the same project, covering either the last 24 hours or the last 7 days.